**Q: Can't I just put `forceLoginMethod` and `forceLoginOrgUUID` in server-managed settings on claude.ai and skip MDM?**

Server-managed settings can't control a first login to Claude Code. A developer receives them only after authenticating into your organization, which is too late to redirect that initial sign-in. Deploy both keys to the machines through your device management tooling instead.

If your organization also distributes server-managed settings from claude.ai, set `forceLoginMethod` and `forceLoginOrgUUID` there as well, and keep them in both places until every client runs Claude Code v2.1.299 or later.